A background job that calls the Claude API from Ruby may want to record which kind of failure ended each attempt. The Anthropic Ruby SDK supplies that classification as a Symbol, so a `case` statement matches on `:overloaded_error` or `:rate_limit_error`, with an `else` branch for the remaining kinds. The Symbol comes from `.type` on a rescued `Anthropic::Errors::APIStatusError`.

```ruby
begin
  client.messages.create(
    model: :"claude-opus-5-6",
    max_tokens: 16000,
    messages: [{ role: "user", content: "Tag this support ticket" }]
  )
rescue Anthropic::Errors::APIStatusError => e
  case e.type
  when :overloaded_error then puts "overloaded"
  when :rate_limit_error then puts "rate limited"
  else puts e.type
  end
end
```